**The `--index` flag of `build-report.mjs`**

`--index` tells the full report viewer, `build-report.mjs`, to write an `index.html` that links every child flow's report. It is meant for cases where several flows, each a run of the claude-api skill's `/claude-api hillclimb` eval loop, proceed in parallel. The argument is the parent directory, and the option is a full-viewer feature. The script path below is relative to the skill's base directory.

```
node shared/evals/report/build-report.mjs --index .claude/hillclimb/
```